A newly appointed workspace administrator wants a quick test from the terminal to see one day of her organization's artifact creation, before asking anyone to build a dashboard.

A single curl command against Get Artifact Activity, the beta Claude API endpoint `GET /v1/organizations/analytics/artifacts`, is enough:

```bash
curl -G https://api.anthropic.com/v1/organizations/analytics/artifacts \
    -H 'anthropic-version: 2026-10-21' \
    -H "Authorization: Bearer $ANTHROPIC_API_KEY" \
    -d 'date=2026-09-01'
```

The `-G` flag makes curl send the `-d` value as a query parameter on a GET request. The `Authorization` header carries the API key as a bearer token, and that key needs the `read:analytics` scope. The `anthropic-version` header, set here to `2026-10-21`, is optional on this endpoint. To check another day, she changes `date` to a different UTC date in YYYY-MM-DD format, no earlier than 2026-01-01.